**Why Claude may not use an earlier turn's thinking blocks**

If an application edits the system prompt, the tools or the messages that come before an old thinking block, Claude does not use that block, and the same is true when the current model cannot read it. This rule on Claude Platform is named preserved thinking. Summarizing older messages through the Messages API's on-demand compaction does not necessarily cost the retained turns their thinking: on models that have preserved thinking, those blocks can remain valid when specific conditions are met. That behavior is called compaction and preserved thinking.